A 30-year hold is the period over which an investor working in Claude can see how a real estate deal pencils out. This long view comes from multi-year projections, a feature that users may choose to use or skip. The projections belong to BiggerPockets, the Claude marketplace plugin that brings real estate investment analysis into Claude and runs the deal calculators found on BiggerPockets.com.